The head of a small data team at a food delivery company answers the same messages every week: a query used the wrong logic, a table returned a permission error, a report ran slowly. He would like those answers stored in the skill that describes the company's data for Claude.

The template in the data-context-extractor skill, from the data plugin in Anthropic's anthropics/knowledge-work-plugins repository, ends with Troubleshooting, which has three parts. Common Mistakes pairs each mistake with an explanation and the correct approach. Access Issues gives a workaround for permission errors on a table and an alternative approach for columns restricted as PII (personally identifiable information). Performance Tips is the third part.

```markdown
### Common Mistakes
- **[MISTAKE_1]**: [EXPLANATION] → [CORRECT_APPROACH]

### Access Issues
- If you encounter permission errors on `[TABLE]`: [WORKAROUND]
- For PII-restricted columns: [ALTERNATIVE_APPROACH]
```

His three recurring messages map onto those three parts.